Client data sits inside a meeting prep file, which is why its contents are limited to what that one meeting requires. Sharing raises a second concern: when an advisor plans to show the client all or part of the file, Claude's instruction is to recommend that the excerpts go through `/compliance` beforehand. Both points are output rules of the `/pre-meeting` skill, part of the Claude for Financial Advisors plugin from Anthropic.